Skill hooks in Claude Code received a per-session limit in version 2.1.304 (October 19, 2026). The skills of one source can register at most 1,024 hooks and 16,384 matcher characters in a session. A source here means a repo, your own folder, or a plugin, so the limit counts all of that source's skills together.